**All three settings side by side in `multiagent`**

`multiagent` is the block of a Claude Managed Agents (beta) agent definition that holds `workflows`, `subagents` and `advisor` together. In this JSON, a workflow may use one existing agent, two agents are listed as subagents, and `claude-opus-5-6` serves as the advisor, a model the agent consults for guidance. The `multiagent_20261001` type and advisor models aren't available on Amazon Bedrock.

```json
{
  "multiagent": {
    "type": "multiagent_20261001",
    "workflows": {
      "type": "enabled",
      "predefined_agents": [{ "type": "agent", "id": "agent_01Lm4cV8yQ2tNs7XbKdR5h" }]
    },
    "subagents": {
      "type": "enabled",
      "predefined_agents": [
        { "type": "agent", "id": "agent_01J8XkN5uT3vHpLqRfWdY2" },
        { "type": "agent", "id": "agent_01HqR2k7vXbZ9mNpL3wYcT" }
      ]
    },
    "advisor": { "type": "enabled", "model": "claude-opus-5-6" }
  }
}
```